Last Tuesday a public library's reading-recommendation assistant began answering differently, and nobody can say who changed its instructions or what they said before. The configuration lives in a throwaway script on one volunteer's laptop.

Claude Managed Agents recommends a different arrangement. Agents (the model, system prompt and tools) and environments (the templates for the containers where tools run) are defined as files and kept in version control. The `ant` CLI then syncs those files to the platform:

```bash
ant apply
```

The command can be run by hand or from CI. The library could begin with one maintainer running it after each reviewed change, and later move the same step into its CI pipeline. Sessions are not part of these files; the library's application continues to start them through the SDK.